A first-year analyst has been told to prepare for Monday's team meeting on live transactions. The investment-banking plugin from Anthropic's anthropics/financial-services repository is already loaded, and he wonders what to type so that Claude picks the right tool.

He needs the deal-tracker skill, which is meant for three situations: managing a book of business, tracking process milestones, and preparing for weekly deal reviews. His task is the third. The skill's description names six trigger phrases: "deal tracker", "deal status", "where are we on", "process update", "deal pipeline" and "weekly deal review". A request that includes "weekly deal review" therefore matches. The plugin's README also lists a command, described as "Track live deals, milestones, and action items":

```
/deal-tracker
```